**Making a Claude Code policy mod test pass across versions**

A test that matches only one refusal message can fail on a different Claude Code version, because the text changed at v2.1.326. When a policy mod (a mod listed in `prependPlugins`) stops another, versions before v2.1.326 throw an error starting like `runner: refused by acme-guard`, where `runner` is the stopped mod and `acme-guard` the policy mod. From v2.1.326 onward, the phrase in the middle is "hooks module left out". An alternation in the pattern passed to `toMatch` covers both: `/^runner: (hooks module left out|refused) by acme-guard/`.